A code reviewer on a bike-repair diagnostics app flags a new import: the module pulls in an HTTP library that appears nowhere in the project's dependency list, yet every test passes. The author argues that working code needs no extra line.

The import is `httpx2`, the maintained fork of `httpx` that the `anthropic` Python SDK 1.x uses. It works because `httpx2` arrives transitively, installed as a dependency of `anthropic`. The reviewer still has the better case: when any project module imports `httpx2` directly, the project should declare it.

```text
anthropic>=1,<2
httpx2>=2.0
```

The old `httpx` entry gets the opposite check. It stays declared only if the project still uses `httpx` for something other than the SDK, such as calls to a parts supplier's service. In this app the library served only the Claude client, so its line is deleted.